Olu built an internal app that hosts Claude Code through the SDK and answers permission requests in code. When it approves a shell command, it sometimes edits the command first, for example to point it at a different output folder. After an upgrade, the edited commands were running under the sandbox's restrictions.

Claude Code 2.1.326 (November 16, 2026) made this deliberate. A command that a permission hook or SDK host rewrites while approving it was changed to stay in the sandbox if the original command was checked as sandboxed. Rewriting alone does not move it out.

When Olu's approver does intend the rewritten command to run outside the sandbox, it can add this:

```
dangerouslyDisableSandbox: true
```

The same option is open to a permission hook that rewrites commands as it approves them.